The curator of a tissue archive gets a request from a research team for new protein stains on decades-old specimens. Little material remains in some blocks, and each new section uses some of it up. She asks whether the team could learn where proteins are located without cutting or staining anything further.

According to Strand AI's listing in the Claude marketplace, its Lattice capability is meant for this situation: teams can recover spatial proteomics, meaning protein information mapped to positions in the tissue, from archival tissue without extra staining or sample consumption. The reason is that Lattice works from routine H&E histology slides and predicts the protein-marker channels from them. The team would upload de-identified whole-slide images through the Strand AI connector in Claude and download the predicted results. Strand AI limits the connector to research use, excluding clinical or diagnostic procedures.